# Code review: a session request that clears more than intended

The change under review builds this body for `POST /v1/sessions`, the Claude API (beta) endpoint that creates a Managed Agents session. The stated goal is to try `claude-opus-5-5` and keep everything else about the agent the same.

```json
{
  "agent": {
    "type": "agent_with_overrides",
    "id": "AGENT_ID",
    "model": "claude-opus-5-5",
    "system": null,
    "tools": [],
    "skills": []
  },
  "environment_id": "ENVIRONMENT_ID",
  "title": "Model trial",
  "metadata": { "team": "docs", "run": "7" }
}
```

**Blocking: `"system": null`.** Null does not mean "no change" here. It clears the agent's system prompt for the session. Delete the key to preserve the prompt. A string would replace it, up to 400,000 bytes of UTF-8 text.

**Blocking: empty `tools` and `skills`.** These overrides, like `mcp_servers`, are full replacements. An empty array clears the list, so this session would have neither tools nor skills. Remove both keys. For later work, note that sending one tool makes it the whole tool configuration and does not append it.

**Fine: `model`.** A model string is valid, as is a `model_config` object. Without the field, the agent's model would be used.

**Fine: `title` and `metadata`.** The title is far below its 500-character maximum. The metadata values are strings, and two pairs fit within the cap of 16, with keys allowed 64 characters and values 512.

**Note on headers.** The endpoint lists `anthropic-version`, `anthropic-workspace-id` and `anthropic-beta` as optional. The last one is typed as an array of beta values.